**My Bedrock Managed Agents session mounts S3. Send Events succeeded, so the sandbox is up, right? And if it isn't, I should resend my message?**

No to both. When a session on Amazon Bedrock has an `s3_mount` or `s3_object` resource, the beta Send Events request (`POST /anthropic/v1/sessions/{session_id}/events`) does not wait for the sandbox. The request succeeds even if the sandbox does not start, so a successful call is no evidence that the sandbox is running.

Do not resend either. Messages that the session accepted are kept when the sandbox fails to start, so they should not be sent a second time. To learn what went wrong, check the session's `session.error` events, which report problems such as a failed mount or copy.